A QA tester at a fitness startup repeats the same loop all afternoon: rebuild the Android app, run the tests, start a virtual phone, tap through the signup screens, take pictures of anything odd, and scroll through system logs. She would prefer to describe each step in plain sentences.

Replicant MCP, an Android MCP server offered as a Claude marketplace plugin, covers each stage of that loop through natural conversation with Claude. Building and testing go through Gradle. Emulators and devices are managed via ADB. UI interactions, such as her pass through the signup screens, are automated through accessibility services. The plugin also captures screenshots and analyzes logcat output, which is the log text she has been reading herself.

With Replicant MCP added to Claude, she can ask for a build, a test run, a screenshot or a log analysis within one conversation.